# Decision guide: which key for plugin and connector work in Claude Enterprise?

Two areas of a Claude Enterprise organization sit in the Admin API rather than the Compliance API: plugins and plugin marketplaces (the Plugins API), and connectors with members' connector requests (the Connectors API). Both accept a Compliance Access Key for reads while the Compliance API is on, so the choice of key depends on whether the task reads or writes.

| Task | Credential | Scope |
| --- | --- | --- |
| Read plugins and marketplaces | Compliance Access Key | `read:compliance_org_data` |
| Read connectors, requests and blocks | Compliance Access Key | `read:compliance_org_data` |
| Create, change or delete plugins | Enterprise Admin API key | `write:plugins` |
| Change plugin installation settings or marketplace settings | Enterprise Admin API key | `write:plugins` |
| Approve or deny a connector request | Enterprise Admin API key | The write scope for connector requests |
| Set or remove a block on connector requests | Enterprise Admin API key | The write scope for connector requests |
| Read the Activity Feed | A key with either scope | `read:compliance_activities` or `read:org_audit` |

**If you are building a dashboard** that displays plugins and pending connector requests, the Compliance Access Key covers it.

**If the dashboard has an Approve button,** add an Enterprise Admin API key. A Compliance Access Key cannot approve, deny, block or unblock.

**If you also want to show a history of decisions,** read the Activity Feed, the Compliance API's record of events. Writes to connector requests and blocks appear in the writing key's organization, with the key shown as an `api_actor`. Connector reads leave no activity, and neither does a write that changes nothing.

The connector rows apply only where the Connectors API is available: it is in beta, requires the `anthropic-beta: ce-connectors-2026-09-16` header, and excludes organizations with HIPAA readiness enabled.